A workshop facilitator wants to split thirty attendees into three small discussion groups, warn them when time is nearly up, and then close the groups. Her developer searches the Zoom Video SDK for breakout rooms and needs to know the term it uses.

The Zoom plugin's Video SDK for Web reference explains that the Video SDK uses "Subsessions" instead of native breakout rooms. A subsession client creates the rooms from an array of names, fetches the list, opens them, broadcasts a message to all of them, and closes them.

```javascript
const subsessionClient = client.getSubsessionClient();

const roomNames = ['Room 1', 'Room 2', 'Room 3'];
await subsessionClient.createSubsessions(roomNames);

const rooms = subsessionClient.getSubsessionList();
await subsessionClient.openSubsessions(rooms);

await subsessionClient.broadcast('Please return to main session in 5 minutes');

await subsessionClient.closeAllSubsessions();
```

`openSubsessions` takes the list from `getSubsessionList()`, and the names go only to `createSubsessions`.